`Claude Code can't find GitHub CLI (gh)` is a message that `/ship` or `/steward`, the Claude Code commands that open and follow up on pull requests, can print on native Windows. Both commands use the GitHub CLI to reach GitHub. To clear the message:

1. Install the GitHub CLI if you haven't.
2. Quit Claude Code and the terminal, editor, or app that it runs in.
3. Run `gh auth login` in a new terminal.
4. Start Claude Code and run the command again.